Thinking can be a hidden output-token line item in a Claude API workload, for example when a model's default runs thinking and the code never sets it. Separating that spend from the rest of the output does not require guesswork if the responses report it. The number sits inside the usage object, under the output token details, at `usage.output_tokens_details.thinking_tokens`. This measurement is available only for responses that include the field.